**My scripted `claude -p` runs never set a permission mode, and after an update they stopped starting in auto mode. What changed?**

Claude Code 2.1.302 changed the starting permission mode for `claude -p` and Agent SDK sessions that don't specify one. Such sessions start in `default` mode in three situations: on third-party providers, with telemetry turned off, or on a fresh install. If your scripts run under any of those conditions, that change explains what you see.

To keep auto mode, the mode in which a classifier checks tool calls, ask for it explicitly:

```bash
claude -p --permission-mode auto
```

The 2.1.302 change covers only sessions with no permission mode set.